`tools.agent_toolset_20260401.default_config` is a nested schema in `anthropic_beta_bedrock_agent`, the data source in the Anthropic Terraform provider that represents a Managed Agents agent on Amazon Bedrock. It has two attributes, and both are read-only. The first, `enabled`, is a Boolean. The second, `permission_policy`, is a set of nested attributes that holds the permission policy for tool execution. The provider is in public beta, so breaking changes may require updates to a configuration.

```text
tools.agent_toolset_20260401.default_config
  enabled            (Boolean)
  permission_policy  (Attributes)
```